**Which ready-made Agent Skills does Anthropic offer, and how do I name them?**

*First week with the Claude API. I want a spreadsheet Skill. Do I have to upload something and get an ID back first?*

No upload is needed for Anthropic's pre-built Agent Skills. Anthropic maintains them, and all users have access to them. In the `container` parameter of a Messages API request, set `type` to `anthropic` and use one of four short names as the `skill_id`: `pptx`, `xlsx`, `docx`, or `pdf`. For Excel spreadsheets, the entry in the `skills` list is:

```python
{"type": "anthropic", "skill_id": "xlsx", "version": "latest"}
```

Add the code execution tool to `tools` too, since every Skill depends on it.